An IT administrator at a regional library keeps a binder of AI tips for staff, and he rewrites it whenever the tools change. He would like to teach something that does not expire so quickly. The AI Fluency Framework, from the Claude Academy course "AI Fluency: Framework and Foundations", is designed to remain relevant as AI systems continue to evolve. Its four competencies, the 4Ds, are meant as a lasting guide for working with these systems: Delegation (deciding what work to do with AI versus independently), Description (communicating effectively with AI), Discernment (evaluating AI outputs and behaviors), and Diligence (ensuring responsible AI collaboration). He can organize staff training under those four headings and file the tool-specific tips beneath them as examples to be swapped out over time.